The AWS KMS key now appears in the Claude Console's key list, so the developer of a farm-equipment troubleshooting bot asks what is left to make the bot's workspace use it.

With customer-managed encryption keys (CMEK) on Claude Platform on AWS, adding a key is followed by attaching it to a workspace. Signed in to the Claude Console through AWS:

1. Select the workspace from the dropdown menu at the top of the Data retention page.
2. Under **Encryption key**, select the key and click **Save**.
3. Select the checkbox confirming that you have read the CMEK documentation, then click **Confirm**.

The message **Workspace settings updated.** appears afterward. Check your selections before confirming: the attachment can't be undone, and it turns on Access Transparency for the workspace unless that is already on.